# Worked example: one theme across a repository, a worktree and a submodule

Theme examples is a plugin from Anthropic's `claude-plugins-official` repository that paints a scene behind the Claude Code desktop window. Suppose a developer has a project at the top of a git repository, with session A in the main working tree and session B in a linked git worktree, a second checkout of the same repository. Neither has chosen a theme of its own.

In session B the developer types:

```
/custom-theme koi-mosaic
```

The plugin has to know which project B belongs to. It asks Claude Code for the session's folder and repository and searches upward from the project folder for an entry named `.git`, opening no file. It notes how it found the project in Claude Code's debug log, in a line that has no path. Had a background step failed, a dim error line would appear in the transcript without being sent to Claude.

A theme applied in a linked worktree is the project's, so `koi-mosaic` becomes the project theme and session A adopts it at its next turn. The developer then wants a bare window in A only:

```
/custom-theme off session
```

Session A clears, and the project keeps `koi-mosaic`. Typing `/custom-theme off` in B would clear the project's theme itself.

Two variations change the outcome. If a session C starts inside a submodule, it keeps a theme of its own folder. If the project were a folder below the top of its repository and B started at the top of the worktree, B would take the theme of the repository's top folder, and the theme applied in B would be saved for that top folder.